**When to hide the "always" button**

Chen's approval dialog for a hotel chain's operations agent shows "Always allow" on every request. A code reviewer asks whether some requests should offer only "once" and "no," and how the interface would tell which ones.

For TypeScript applications, the Claude Agent SDK supplies a hint. The third argument of the `canUseTool` approval callback is an options object, and when it carries `suppressAlwaysAllowRule: true`, the application should skip the always-allow choice for that request. Chen's dialog can check for the hint before it lists its buttons and leave out "Always allow" when the value is `true`.

Two limits apply. The hint requires Agent SDK v0.3.268 or later, so Chen needs to confirm the project's version. It is also absent from Python: the `context` argument passed to `can_use_tool` doesn't carry it, so a teammate's Python service can't read it there.